**The workflow prompt keyword in Claude Code**

The workflow prompt keyword in Claude Code was narrowed in version 2.1.178, released June 15, 2026. It began triggering only on explicit phrases such as "run a workflow" or "workflow:", and a mere mention of the word stopped setting it off. The same change gave the keyword a purple shimmer highlight.